Who reviews Safety Cases for an eligible end customer, and where that customer's data is stored, both follow from one choice. A platform offering Enterprise Frontier Safeguards (EFS) on Amazon Bedrock picks, customer by customer, the holder of the S3 bucket and KMS key. Keeping them means the platform takes on both storage and review. Leaving them with the end customer places the data in the customer's bucket and makes review the customer's job.